**Our on-call is tired of 400s from changed history. Is there a switch that makes the Claude API tolerate it, and what's the catch?**

The setting is `prefix_mismatch_behavior`. It applies on models with preserved thinking, where the prefix check verifies that `system`, `tools` and earlier messages ahead of a thinking block haven't changed. When a request fails that check, the setting selects one of two results: the request gets a 400 error, or the API drops the thinking blocks that failed. Choosing the drop quiets the pager, but dropping thinking has a cost, so it isn't a free fix. The response's `input_transformations` lists the blocks that were dropped or let through. The underlying repair is to stop changing earlier content and only append.